**Q: A turn in my Compliance API local session transcript says `not_captured`. That means Anthropic stored nothing for that turn, right?**

No, you can't conclude that. On GET `/v1/compliance/apps/sessions/local/{local_session_id}/messages`, a message with `provenance.type` of `content_unavailable` and `reason` of `not_captured` tells you the content was not captured for compliance retrieval. It is not proof that no record was stored. Content that the storage layer's access policies withhold also reads `not_captured`, and while the turn is recent that same withheld content can read `not_yet_available` instead. Read `not_captured` as "this endpoint cannot return the content," and leave the question of whether a record exists open.